**Administrator briefing: what to review after Claude Code 2.1.326**

Five changes in Claude Code 2.1.326 affect organizations that deploy Anthropic's coding tool with managed settings, meaning settings that administrators control.

**Auto mode environment list.** A managed `autoMode.environment` list that lacks `"$defaults"` now replaces every built-in entry in Claude Desktop and Agent SDK apps too. Administrators who want the built-in entries should add `"$defaults"` or copy the sensitive-target ones into their list.

**Plugins that now load.** Some enabled plugins had been refused because a display field in their `plugin.json` was malformed. Those plugins now load, and their hooks and MCP servers come with them. Anthropic's changelog advised administrators to check the plugins they deploy.

**Telemetry counts.** Cowork cloud sessions hold an organization's OpenTelemetry export until the first turn. When a session never receives a message, it sends nothing, so the `claude_code.session.count` metric can fall.

**Sandbox writes.** Commands running in the sandbox on macOS, Linux and WSL no longer write to some sensitive home folders by default. The `sandbox.filesystem.allowWrite` setting can allow some of them, and it works in managed settings as well as user settings.

**Proxies.** Remote Control requests now pass through a proxy using a CONNECT tunnel. A proxy that refuses CONNECT stops Remote Control with an error. The session debug logs that Remote Control writes under `--verbose` moved to `~/.claude/child-logs/`.